**Effort level: how a migrated request gets its value**

The effort level, set in `output_config.effort`, governs thinking depth once a Claude API request uses adaptive thinking (`thinking.type` `"adaptive"`). Its value is picked in two steps. First, begin at the level recommended for the model being called, for example the level recommended for Claude Opus 4.6. Second, run the application's own evaluations at different levels and compare the results. The `budget_tokens` number that the request carried under extended thinking plays no part in either step and shouldn't be translated into a level.